**A scheduled task waits for approval after migration**

After a Claude Desktop device migrates to the Enterprise Admin Console, a scheduled task may stop at a step that needs approval and wait for the user. The cause can be that the task came over with no permission mode. Migration drops the mode in two cases: the task wasn't on Auto or bypass permissions mode, or the tab it belongs to, Claude or Code, doesn't offer Auto. Runs that require an approval keep waiting on the user until the user sets the task's permission mode again.